A recipe app is choosing a model for its cooking assistant, and one requirement is settled: when the cook switches to a different dish, the backend must add system-level instructions to the session already in progress. In Claude Managed Agents the `system.message` event does this, and it is model-gated, so the requirement narrows the choice.

The event is supported on Claude Fable 5.2, Claude Mythos 5.2, Claude Fable 5.1, Claude Mythos 5.1, Claude Fable 5, Claude Mythos 5, Claude Opus 4.8 and later, Claude Sonnet 5.5 and later, and Claude Haiku 5.5. Claude Sonnet 5 is not supported.

The team had planned on Claude Sonnet 5, which would reject the event with a `model_does_not_support_mid_conversation_system` validation error. Setting the agent's primary model to Claude Sonnet 5.5 or another listed model meets the requirement, and the event is then sent with `POST /v1/sessions/{id}/events`.